An estimated success rate, a median portfolio value at key ages and a 10th-percentile downside give a probabilistic view of a retirement plan. These Monte Carlo results can appear in an analysis by Claude Opus 5.5, and changing the assumptions behind them moves them meaningfully. Next to them, Opus 5.5 can provide a snapshot of current finances, the strategies whose modeled effect is greatest, and weak points like sequence-of-returns risk, meaning the outsized harm of a market downturn in the first retirement years.